**Checking size, seeing creation times and cleaning up Skill outputs**

How large is the workbook an Agent Skill just made, which files exist, and how is an unneeded one removed? The Claude Files API answers all three through the Anthropic Python SDK, given a `file_id` from a Messages API response.

```python
client = anthropic.Anthropic()

info = client.files.retrieve_metadata(file_id=file_id)
print(info.filename, info.size_bytes)

for f in client.files.list():
    print(f.filename, f.created_at)

client.files.delete(file_id=file_id)
```

Name and byte size come from `client.files.retrieve_metadata`, the full inventory with creation times from `client.files.list`, and removal from `client.files.delete`.